Priya, a backend developer at a logistics company, has been told that her team will build on Claude through Amazon Bedrock. So far she has learned from scattered blog posts, and she wants one ordered path from a first request through to agents.

Claude Academy, at academy.claude.com, offers a course called "Claude with Amazon Bedrock" that fits her need. After an introduction with an overview of Claude models, its modules cover working with the API, prompt evaluations, prompt engineering, tool use, Retrieval Augmented Generation, features of Claude, the Model Context Protocol (MCP), and agents.

Priya can begin with the API module, whose lessons include accessing the API, making a request, multi-turn conversations, system prompts, temperature, streaming and structured data. Later, the features module teaches extended thinking, image support, PDF support, citations and prompt caching.